# Glossary: Six Terms for Working with the Claude Files API

**File object.** The record that Anthropic's Files API returns after an upload. Its `type` is `"file"`, its `id` looks like `file_011CNha8iCJcU1wXNR6q4V8w`, and it carries `filename`, `mime_type`, `size_bytes`, `created_at`, `expires_at` and `downloadable`.

**`downloadable`.** A field on the file object that reads `false` for every file you upload. Only files that skills or the code execution tool create can be downloaded.

**Code execution pairing.** A pattern for which the Files API is particularly useful. Inputs such as datasets and documents are uploaded for the code execution tool, and outputs such as charts are downloaded afterward. The dataset you sent in cannot be downloaded again, while the chart the tool produced can.

**Workspace.** The isolation boundary for files. A stored file has no tie to the end user, conversation or session behind the upload, and any API key with access to the workspace can access any file uploaded to it.

**Default Workspace.** The workspace open to every service account and to every user whose organization role allows API access, in addition to whichever workspaces they have been added to. Because so many identities can use it, files that must stay separate belong in a workspace of their own, reached only with keys scoped to that workspace.

**Workspace limit.** The default ceiling of 1,000 workspaces for each organization. An application that assigns one workspace to each tenant draws against this number, and an organization that needs more contacts its account team.